# Three kinds of tools in the hosted commerce-agents shopping agent

When the shopping agent from Anthropic's commerce-agents repository runs on the Managed Agents API (beta), its manifest, `agent.yaml`, gives it tools of three kinds. They differ in where they come from and what they are for.

| Kind | Count | Origin |
|---|---|---|
| Storefront tools | 13 | The `storefront` MCP (Model Context Protocol) server |
| Presentation tools | 7 | Custom tools that the host app executes |
| Built-in agent tools | 1 enabled | The Managed Agents platform |

**Storefront tools** are `search_products`, `get_product_details`, `get_cart`, `add_to_cart`, `update_cart_item`, `remove_from_cart`, `get_preferences`, `save_memory`, `recall_memories`, `get_orders`, `get_order_status`, `search_policies` and `get_fulfillment_options`. This MCP toolset is deny-by-default, so a tool that the server adds stays unusable until the manifest enables it. Reads go through without confirmation, while writes carry the `always_ask` policy and pause the session. Whichever policy the manifest sets, the server itself enforces provenance and caps.

**Presentation tools** are `present_products`, `present_comparison`, `present_plan`, `present_guide`, `present_order_status`, `checkout` and `present_suggestions`. The business's application carries them out, not the MCP server. In this repository `checkout` places no order and charges no card: it renders the cart for the host to complete.

**Built-in tools** are switched off with one exception. The manifest enables `read`, because that is the tool the platform uses to load skill bodies.